Rolling back Claude Code's self-hosted Agent Proxy after an update in Kubernetes depends on still having the earlier build. The point at which it is no longer needed is specific: a Claude Code session has worked through the new pod. Until then, don't delete the old image, and keep a record of the value that identified it in the Deployment's `image` field. That value is the previous `sha256:` digest, and you retain it together with its image.